**Decision guide: should your Claude Console organization leave thumbs up / thumbs down feedback enabled?**

Claude Console gives Admins a choice about one specific kind of user feedback: the thumbs up / thumbs down ratings that members of the organization submit. The recipient of those ratings is Anthropic. The questions below lead from the decision to the setting.

**Are you the person who can decide?** The ability to manage this feedback belongs to an Admin of the Claude Console account. A member who wants the setting changed should bring the request to an Admin.

**Do you need to know what happens to feedback after it is submitted?** Anthropic's Privacy Center has an article titled "How long do you store my organization's data?" It gives more information on how Anthropic collects, uses, and stores feedback data. Reading it first lets an Admin choose with those details in view.

**Which outcome do you want?**

| Goal for the Console organization | Feedback switch |
|---|---|
| Let members send thumbs up / thumbs down feedback to Anthropic | On |
| Stop members from sending thumbs up / thumbs down feedback to Anthropic | Off |

**Where is the choice applied?** The feedback switch sits under Usage data and feedback on the Data retention page of Claude Console. An Admin toggles it there to match the row chosen in the table.